**Getting Claude's bounding boxes as JSON**

A program that crops tables or reads form fields needs box positions it can parse, and coordinates written into sentences are awkward to consume. On the Claude API, the way to receive JSON is to define a schema for the reply. The schema might give each detected table, field or UI component its own four-number array in the order `[x1, y1, x2, y2]`. The feature that accepts such a schema is called structured outputs.